**Three questions to ask a customer before building on the Claude Enterprise Admin API**

The same Admin API code can meet different conditions in two Claude Enterprise (claude.ai) organizations. An integrator should learn three things about the organization first.

**Does an identity provider create your users automatically?** With JIT or SCIM provisioning in place, the organization cannot create invites through the API. An onboarding feature built on `POST /v1/organizations/invites` would be unusable there.

**Does your plan draw members from a finite seat pool?** On such a plan, each invite claims a seat from the lowest tier that has room, and the request has no parameter for choosing a tier. Once the pool is exhausted, the endpoint answers 400 and buys nothing. The integration should tell the operator to add seats through the organization's plan management and then resend the invite.

**Do you have the Compliance API?** The answer determines what can be seen of member sign-outs, a beta Admin API capability that signs a person out everywhere while keeping their membership. Two records exist:

| | Audit log export | Activity Feed |
| --- | --- | --- |
| Access | Downloaded by owners in claude.ai | Requires the Compliance API |
| Completed sign-out | Recorded | Recorded, with counts of trusted devices and sessions ended |
| Request that stopped partway | Absent | Recorded with `completed` set to `false` |

The event name to search for is `org_user_trusted_devices_revoked`. The **Sign out everywhere** action on the Members page records that event as well, so the name alone covers sign-outs from both routes.